`quora-ads-account-review` is one of the skills in Quora Ads Optimizer, a Claude marketplace plugin made by Automations.app. Its job is to audit Quora Ads accounts. The listing ties the audit to three moments, placing it before each of them: reallocating budget, diagnosing underperformance, or onboarding a new advertiser.